The `build-zoom-phone-integration` skill, the Zoom Phone reference in the partner-built Zoom plugin of Anthropic's knowledge-work-plugins repository, declares its trigger phrases in the front matter of its SKILL.md file. There are ten of them, covering product names, URI scheme names and call-data terms:

```yaml
triggers:
  - "zoom phone"
  - "phone smart embed"
  - "zoom phone api"
  - "zoom phone webhook"
  - "call history"
  - "call handling"
  - "zoomphonecall"
  - "zoomphonesms"
  - "phone crm integration"
  - "call element"
```